A security engineer at a medical device company is preparing to hand out a set of internal add-ons to staff, and she assumes an automated check will flag anything risky before people install them. Her organization is on a HIPAA-ready Claude Enterprise plan, with the HIPAA configuration applied to Claude Code (local mode) and Claude Cowork (local mode).

That assumption does not hold here. Skill and plugin security scanning isn't available while the HIPAA configuration is applied. The organization therefore has to do the review itself, examining each skill and each plugin before providing it to members. For the engineer, this means adding a manual review step to her rollout plan, with every skill and plugin looked over individually before it reaches anyone in the organization.